Marisol runs a small bakery and spent an evening working out a holiday menu with Claude. Her business partner wants to read the discussion, and Marisol also wonders whether her other conversations, about pricing and staff schedules, are already visible to someone.

They aren't, because every chat with Claude is private by default. To show her partner the menu discussion, Marisol can use chat sharing, which produces a snapshot of that one conversation and a direct link to it. She clicks "Share" in the upper right corner of the chat, clicks "Share" again in the pop-out, and sends the link. Anyone holding the link can view the snapshot. If the bakery were on a Team or Enterprise plan, public sharing would not be available, and by default she could share only with members of the same organization.